**The `anthropic-workspace-id` header on Claude Platform on AWS**

`anthropic-workspace-id` is the HTTP header that tells Claude Platform on AWS, the Anthropic-operated Claude offering accessed through an AWS account, which workspace an API call targets. Inference requests and resource requests both carry it. Its value is a workspace ID in tagged format: the prefix `wrkspc_` followed by an alphanumeric identifier.

```text
anthropic-workspace-id: wrkspc_01AbCdEf23GhIj
```